The activity `org_compliance_api_settings_updated` appears in the Activity Feed, the Compliance API's record of who did what and when, each time the Compliance API is turned off or back on in Claude Console. It shows who changed the setting and when. It is an exception to the pause in recording: the disable is logged although other activity isn't recorded while the Compliance API is off. Access Transparency events are another exception.